Take a client that first counts the tokens in a prompt and then sends the prompt on Claude Models on Google Cloud (Anthropic managed). Its two calls are authorized by two different IAM permissions. The count, `POST /v1/messages/count_tokens`, requires `messages.countTokens`, while the send, `POST /v1/messages`, requires `messages.create`. Granting Claude User or Claude Admin satisfies both steps, and Claude Viewer satisfies neither.